**I'm Owner on our Claude Team plan. Enough to link a cloud account, or do I need more?**

That role qualifies, with two conditions. Linking in Anthropic's Verification Portal accepts Admin in the Claude Console, or Owner or Primary Owner on a Claude Team or Claude Enterprise plan. The first condition is that you need such a role in every organization that's linked to yours in the portal.

The second is on the cloud side, where an admin of the account runs a short setup. For AWS that's an account admin, and for Google Cloud a project owner. For Azure you need a directory admin and a subscription owner. If those people aren't you, send them the commands that the portal shows.